The string shorthand `agent="agent_abc123"` tells Claude Managed Agents to start a session (a stateful interaction with a pre-created agent) on whichever agent version is latest at session-creation time. An `agent` object that leaves out `version` resolves the same way. Adding an explicit `version` pins the session for reproducibility. Both forms appear below in the Python SDK, with `environment_id` naming the container template:

```python
latest = client.beta.sessions.create(
    agent="agent_abc123",
    environment_id=environment_id,
)

pinned = client.beta.sessions.create(
    agent={"type": "agent", "id": "agent_abc123", "version": 3},
    environment_id=environment_id,
)
```